Recipe-app editors want nutrition facts gathered from two trusted sites by a helper that can look things up and do nothing else.

In Claude Managed Agents (beta), this helper is the fetcher in a three-agent split, where a lead assigns tasks and a writer changes files. The fetcher reads webpages and search results. It holds only `web_fetch` and `web_search`, each with `allowed_domains`. Ask in its system prompt for short results in the format you want. Its tools in Python:

```python
tools = [
    {
        "type": "agent_toolset_20260401",
        "default_config": {"enabled": False},
        "configs": [
            {
                "name": "web_fetch",
                "enabled": True,
                "allowed_domains": ["foods.example.com", "labels.example.com"],
            },
            {
                "name": "web_search",
                "enabled": True,
                "allowed_domains": ["foods.example.com", "labels.example.com"],
            },
        ],
    },
]
```

Data can still leave through this agent. The fetcher can send some of what it reads to the sites on its `web_fetch` list, and to the search provider inside its queries.